**Troubleshooting: workspace questions about a Claude API federation rule**

A federation rule connects an external OIDC identity to Anthropic by checking its match conditions and minting an OAuth access token for the resolved target. When the workspace behavior is surprising, fetch the rule with `GET /v1/organizations/federation_rules/{federation_rule_id}`. Use an OAuth access token with the `org:admin` scope for that call, since Admin API keys are not accepted.

**"The rule covers three workspaces, but my token is scoped to only one."** This is how the rule is designed. Every token that it mints is scoped to a single workspace where the rule is enabled. With more than one workspace enabled, the choice belongs to the caller and is made at exchange time, so check which workspace the caller selected.

**"Does the service account need to belong to the workspace?"** Look at how the rule is enabled. The example response shows `applies_to_all_workspaces`, `workspace_id` and `workspace_ids` among its top-level fields, next to `id`, `name`, `description`, `issuer_id`, `issuer_name`, `oauth_scope`, `token_lifetime_seconds` and `attributes`.

- If the rule is enabled via `workspace_ids` or `applies_to_all_workspaces`, the target service account must be a member of the token's workspace. It counts as a member of the default workspace implicitly.
- If the rule has only the legacy `workspace_id` binding, membership is not enforced.

**"Which service account should I check?"** The `target` object identifies it. In the example response, `target` has `type` set to `"service_account"`, a `service_account_name`, and the `service_account_id` `svac_01SDCCSbTxrXDpWc1phhtcfK`, which shows the `svac_` prefix.